# How to extend an existing DLP program to Claude Enterprise with inference hooks

Inference hooks is the inline data loss prevention (DLP) feature that Anthropic announced on August 5, 2026. These steps outline a deployment; Anthropic's documentation covers configuring the DLP server.

1. **Confirm eligibility.** At launch, inference hooks was offered in beta to Claude Enterprise customers.

2. **Choose the server that will issue verdicts.** The feature runs on an open, webhook-based protocol whose schema is published. You can therefore point it at the same server your other tools already report to. Anthropic names Netskope, Palo Alto Networks, Proofpoint and Zscaler as examples, along with an AI security server built in-house.

3. **Turn it on once.** Inference hooks is enabled at the organization level. That one configuration reaches Claude Enterprise surfaces such as chat, Claude Code and Cowork, and it extends to tool calls made through MCP connectors, skills and plugins.

4. **Plan the rollout.** Three controls are provided to simplify it:
   - Shadow mode always allows requests.
   - Role-based exclusions leave chosen roles out.
   - Percentage-based rollouts phase the feature in by percentage.

5. **Tune the settings.** Failure-policy tolerance, timeouts and other settings can be customized to match your organization's risk tolerance.